**Five entry points to Claude Code in the cloud**

Running `claude --cloud` starts Claude Code on cloud infrastructure, where it keeps going after you close your laptop. Selecting **Cloud** in the Desktop app leads to the same kind of session, and so does starting from the Claude mobile app or from claude.ai/code. A cloud scheduled task can start one as well. Whichever route you take, the result is called a cloud session.